**Open-ended and long minute-level queries need rewriting**

Two request patterns that worked on the Claude Enterprise `usage_report` and `cost_report` endpoints do not carry over. One is a bucketed query with no end date. The other is a one-minute series stretching across a week or a month, since `1m` buckets could span 31 days there. The beta Usage and Cost Analytics API caps `1m` requests at 24 hours each and expects `ending_at` whenever results are bucketed. Bucketing is also opt-in: instead of the old `bucket_width` defaulting to `1d`, the caller passes `time_bucket_width`, whose accepted values are unchanged.